**Q: Why does the corporate-legal plugin treat an annual report filing as such a big deal? It feels like paperwork.**

The entity-compliance skill in anthropics/claude-for-legal gives its reasoning in the message it has Claude show non-lawyers before directing or confirming a filing. Filing a Statement of Information, annual report or franchise tax return with a Secretary of State has legal consequences, and the skill names three. The filing is a formal representation from the entity. It carries fees. Missed or incorrect filings can cause loss of good standing or franchise-tax defaults. Those consequences are why the skill gates the step and asks a non-lawyer whether an attorney or a qualified registered agent has reviewed the filing.